**How do I find the ID of our default workspace on Claude Platform, and can I use it with the workspace endpoints like any other ID?**

There are two handy places to read it. API responses for the default workspace carry its `wrkspc_` ID in the `anthropic-workspace-id` response header. If you have a Developer API key scoped to the default workspace, that key's `scope` field holds the same ID.

Both the Get Workspace and Update Workspace endpoints accept the ID. The catch is renaming: Update Workspace rejects a new name for the default workspace, which can't be renamed. A script that renames workspaces through Update Workspace should skip the default one.